Full coverage is both the starting point and the reset state for role scoping in Claude Enterprise Inference hooks. With no roles excluded, which is the default, each governed request is inspected by the AI security server, except when **Inspect** is **Only selected roles**. One switch under **Who is inspected** opens role scoping (beginning on **Everyone except excluded roles**) and also undoes it: turned off and confirmed, it clears the excluded roles and disables **Only selected roles**. That switch is **Limit by role**.